Ingrid maintains a popular charting library. She likes Claude to check its changes against the test suite before committing, and she wonders whether that also works on a contribution from an outsider who copied the project to their own account.

With the Claude Code GitHub Action (anthropics/claude-code-action), she can instruct Claude in her request to run tests locally before commits. One exception applies: this is not available on pull requests whose author does not have write access. The condition concerns the PR's author, so Ingrid's own write access doesn't lift it.

The outsider's contribution is a pull request from a fork, and such pull requests need this setting:

```yaml
allow_fork_prs: "true"
```

For another way to get test results on fork pull requests, the action's FAQ points to its Security documentation.